Code execution tool workflows on Claude Platform are a natural match for the Files API. Inputs such as datasets and documents are uploaded first, and outputs such as charts are downloaded afterward. Download has a restriction: it works only for files that the code execution tool or skills created. A file that the developer uploaded has `downloadable` set to `false` and can't be downloaded.